A product manager named Rosa has two tickets about her team's Model Context Protocol (MCP) integration. In one, users complain about signing in again several times a day. In the other, an engineer notes that a lightweight client with nowhere safe to keep secrets received a long-lived credential anyway.

Both tickets match the interoperability gap that SEP-2207, an MCP proposal created on 2026-02-04, warns about. Without guidance on refresh tokens, implementations may behave inconsistently. One result is poor user experience through frequent re-authentication; another is a security issue, where refresh tokens go to clients that cannot store them securely. The proposal's client guidelines accordingly apply to clients that intend to use refresh tokens and can store them securely. Rosa can use it to frame both fixes, taking binding requirements from the current MCP specification.